At the end of term, a teacher using a macOS 27 feedback app has two hundred essays and a single rubric. The app's developer imagines uploading the rubric once, then handing over all the essays as one big job to be collected later.

On Claude Platform those two ideas correspond to the Files API and to batch processing. Neither can be reached through Claude for Foundation Models, the beta Swift package that makes Claude a server-side model in Apple's Foundation Models framework. The package exposes only what Apple's provider protocol can express, and that protocol has no representation for either feature.

Within the app, the available route is ordinary `LanguageModelSession` calls such as `respond(to:)`, one request for each essay. The package is not a general-purpose Messages API client, so a design that depends on uploads or bulk jobs cannot be built on it. Anthropic's Client SDKs provide direct API access in other languages.